**Questions and answers about GoPlus AgentGuard**

*What is GoPlus AgentGuard?*
It is a plugin that appears in the Claude plugin marketplace. The marketplace listing presents it as a security guard for AI agents and says that it blocks malicious skills, prevents data leaks and protects secrets.

*How many detection rules does it have?*
The listing gives the count as "20+" rather than as an exact figure.

*Which threats do the rules address?*
Three categories are named in the listing: dangerous commands, secret exfiltration and risky on-chain actions. Secret exfiltration refers to secrets being taken out of a system without authorization, and on-chain actions are those performed on a blockchain.

*How many tools does the plugin provide?*
It lists seven, all exposed through MCP (Model Context Protocol).

*What are the tools called?*
One is a skill scanner tool, `skill_scanner_scan`. Four carry the registry prefix: `registry_lookup`, `registry_attest`, `registry_revoke` and `registry_list`. The remaining two are action scanner tools, `action_scanner_decide` and `action_scanner_simulate_web3`.

*Does the plugin deal with blockchain activity?*
By the listing's account it does so in two ways. Risky on-chain actions form one of the three areas that the detection rules cover, and simulating Web3 transactions is among the jobs of its tools. The tool list includes `action_scanner_simulate_web3`, the only one of the seven with Web3 in its name.